`cma-onprem-server` is a Kubernetes Secret, and it stores the server API key and the encryption key for self-hosted Claude Managed Agents. You'll have it if you first installed release 0.15.0 or earlier and your server values file sets `earlierNames: true`, which preserves earlier object names across upgrades. Documented commands call the same Secret `cma-server-keys`, so put `cma-onprem-server` in its place before you run them. Changing only the prefix of the documented name won't produce it.